A hotel group's agent sends one subagent per city to adjust room rates. The developer's log shows an error result for a call ID it has never seen, followed by the call itself, which the client then runs.

Claude Managed Agents sessions with async tools can produce this order. When the server closes a subagent's call, a copy of its error result usually reaches the primary thread's stream, sometimes before the call's own event. Don't start a call that already has a result, or whose thread has terminated.

Record result IDs even for unknown calls, as in this Python loop body, where `start` is your own function:

```python
if event.type == "user.custom_tool_result":
    closed.add(event.custom_tool_use_id)
elif event.type == "agent.custom_tool_use" and event.id not in closed:
    start(event)  # your code, which also checks evaluated_permission
```

The copy arrives usually, not always, so also track `session.thread_status_terminated` events and drop calls from those threads.